The smoke test that Farid wrote for his agency's runner image stops after one exchange. He wants proof that a second message also reaches a session that is already running.

Claude Code's `--cloud` flag, given a session ID, posts a user event to the existing session and exits. In a test script for a self-hosted environment (public beta on Team and Enterprise plans), the follow-up turn looks like this:

```bash
followup_json=$(claude -p "$TURN2" --cloud "$SESSION_ID" --output-format json < /dev/null)
jq -e '.ok == true' <<<"$followup_json" >/dev/null
```

`TURN2` is the follow-up message, and `SESSION_ID` is the `session_id` printed when the session was created. The `jq -e` line confirms that the JSON reports success. Claude's reply is read separately from `$E2E_REPLY_DIR/<session_id>.txt`, the file that the runner's Stop hook appends to when a turn finishes. The call authenticates with a claude.ai OAuth token, and API keys aren't accepted.